**Q: In the metrics table from the Marketing plugin's performance-report skill, "At risk" still means below target, just not badly below. Is that how it's defined?**

That matches the definition. In the skill, which is in Anthropic's knowledge-work-plugins repository, "At risk" means below target but within an acceptable range. The two other status indicators are "On track", for a metric meeting or exceeding its target, and "Off track", for one significantly below target. These labels fill the last column of the Key Metrics Dashboard, the summary table of core metrics, which has six columns:

| Metric | This Period | Prior Period | Change | Target | Status |
|---|---|---|---|---|---|